**Decision guide: choosing a monitor tool in the Monte Carlo MCP server**

Creating monitors is one of four activities that the Claude marketplace listing credits to the Monte Carlo MCP server. The other three are querying alerts, exploring lineage and evaluating AI agent performance. The listing says that the server gives Claude direct access to the user's data & AI observability platform for this work, across the entire data stack.

Monitor creation is split among four tools, so the choice starts with the kind of monitor wanted:

- For a validation monitor, the matching name is `createValidationMonitorMac`.
- A metric monitor corresponds to `createMetricMonitorMac`.
- When the need is a comparison monitor, the tool is `createComparisonMonitorMac`.
- Custom SQL monitors have `createCustomSqlMonitorMac`.

Each name follows one pattern: `create`, then the kind of monitor, then `MonitorMac`.

Some requests call for retrieving something and creating nothing. A question about monitors points to `getMonitors`, and a question about audiences points to `getAudiences`. Both accompany the four creation tools.

Other requests concern neither monitors nor audiences. For these the server's tool list has four general entries. A test of the connection matches `testConnection`, domains match `getDomains`, the user matches `getUser`, and the current time matches `getCurrentTime`. Of those four, `testConnection` is the only one whose name does not begin with `get`.